Step 7 of month-end-prep, a skill in Anthropic's Small Business plugin, has Claude write the P&L (profit and loss) narrative, a plain-English summary of the month that aims for 150–250 words. The skill describes it as "the kind an owner would share with their spouse or accountant, not a CFO memo." Jargon is to be avoided, and any term outside plain English gets a definition, such as "MoM" for month over month. The headline states money with a currency code such as AUD and never with a bare symbol.